`mid-conversation-tool-changes-2026-07-01` is the beta for by-reference tool changes. It is documented for the Claude API, Claude Platform on AWS, Claude Models on Google Cloud (Anthropic managed), Microsoft Foundry, Claude in Amazon Bedrock (`bedrock-mantle`) and Google Cloud Vertex AI. That list of six is wider than the one for `inline-tools-2026-09-15`, the beta for defining a tool inside a message, which omits the last two platforms.